# Operations checklist: HTTP behavior and streaming with the Anthropic Ruby SDK

Use this list before putting a multithreaded Ruby service that streams Claude responses into production. Each item names the Anthropic Ruby SDK release that introduced it.

**Configuration**
- [ ] The base URL can come from an environment variable (0.1.0-beta.7, 2025-05-15).
- [ ] Base client options can be inspected, but not reassigned, through the read-only attributes exposed in that same release.

**Concurrency**
- [ ] Capacity planning reflects the default connection pool size limit, which 0.1.0-beta.7 raised to a minimum of 99.
- [ ] Workers that may be interrupted run 1.13.0 (2025-10-29) or later, where the core HTTP client began handling thread interrupts.

**Streaming**
- [ ] The code uses the streaming helpers from 1.2.0 (2025-07-18).
- [ ] Beta streaming paths run on at least 1.3.0 (2025-07-28), which added the beta stream implementation and an example of fine-grained tool streaming.
- [ ] Log filters expect the streaming error message to say 'required'; before 1.4.0 (2025-08-05) it said 'recommended'.

**Diagnostics**
- [ ] Response headers are logged for streams and for errors, both exposed in 1.10.0 (2025-09-29).
- [ ] Stream status is logged through the `MessageStream` methods added in 1.13.0:

```ruby
# stream is a MessageStream
stream.headers
stream.status
```

**Testing**
- [ ] HTTP calls are stubbed with webmock, supported since 0.1.0-beta.7.
- [ ] Assertions on nested objects use the recursive `#to_h` conversion exposed in that release.

The earliest release that satisfies every item is 1.13.0.